Your default scope comes into play whenever an agent in Claude Managed Agents asks for a token without stating permissions: the authorization server confirms that the caller is allowed that default. If permissions such as `tickets:read` are stated, those are what the caller must be allowed. Handlers for workload authorization grants (beta, by request) need both paths, since the `scope` parameter might be missing from the request.